**How to build a training course for Claude's Chat**

Anthropic's curriculum model has three steps: teach the signature move first, advance along the Description spectrum, and revisit Discernment at every step. The signature move is the behavior that most reliably lifts other skills, Description covers the ways of shaping what Claude gives you, and Discernment covers evaluating what comes back. The steps below apply the model to Chat.

1. **Start with iteration.** Refining through follow-up turns is Chat's signature move. Anthropic's AI Fluency Index found that iterating users are stronger on every other measured dimension, and that one-message users show almost no critical evaluation.
2. **Teach the Basic level.** Cover iteration, model selection, file uploads and web search. Demonstrate them, then let people explore with their own tasks. Close by asking whether the response is actually usable or needs another turn.
3. **Teach the Middle level.** Cover Artifacts, thinking and effort, and connectors. Pair creation with format specification, and present higher effort as "when you want Claude to think harder". For the closing check, have learners read the thinking and decide whether the reasoning holds or Claude just sounded confident.
4. **Teach the Lasting level.** Cover Projects, custom instructions and memory. Show how a well-set-up Project changes every conversation in it. End by asking whether the Project feeds Claude the right context or just more context.

Each session keeps the same shape, whether it is a formal module or a quick team meeting. It reinforces iteration, introduces features relevant to these learners, and finishes with a Discernment check, a "now question it" step. Adapt the features and checks to what the team actually uses.